A translation agency's developer is connecting a self-hosted Claude Managed Agents server to a cloud secret manager through the `secret_store` settings section. He notices that the AWS, Google Cloud and Azure blocks contain a location and a name prefix but no login fields, and wonders how the server proves who it is.

It uses authentication that it already knows. To AWS Secrets Manager and Google Cloud Secret Manager, the server authenticates the same way that it does for inference. To Azure Key Vault, it authenticates with Microsoft Entra ID, as it does for Microsoft Foundry.

The developer's remaining job is permissions. He grants access to the identity that the server runs as, using the file for his secret manager in the release archive's `iam/` directory. HashiCorp Vault differs from the three clouds: its block sets one login method, `approle`, `kubernetes` or `token_file`.